`runner.Params` holds the request parameters used by the Go SDK's beta tool runner (`BetaToolRunner`), the helper that automates tool use loops on the Claude API. Edits to `runner.Params` take effect only on later requests. A tool call that Claude has already made still gets executed by the runner, so modifying the parameters cannot block it. An approval check inside the tool's handler function is the way to stop such a call.